Every night a retailer's catalog-cleanup service gives an agent thousands of product records, and the operations team wants one log line per batch job saying which job finished and how. The service uses Claude Managed Agents (beta) with dynamic workflows, in which the agent starts runs to handle work with many pieces. The event to log is `workflow_run.status_ended` on the session's event stream. It identifies the run in `event.workflow_run_id` and tells how the run ended in `event.result.type`, so both halves of the log line come from one event. In Python:

```python
for event in stream:
    if event.type == "workflow_run.status_ended":
        print(f"Run {event.workflow_run_id} ended: {event.result.type}")
```

The `stream` variable comes from `client.beta.sessions.events.stream(session.id)`. TypeScript code reads the same two fields under the same names, and the ID matches the one seen earlier on `workflow_run.created`.